**Questions and answers: licensing through the Getty Images MCP server in Claude**

The Getty Images MCP server is an integration in the Claude marketplace that connects a Claude conversation to Getty Images content. These answers draw on its marketplace listing.

*Who is able to use it?*
Use is limited to people who already have the right access at Getty Images. The listing's wording is that "An existing Premium Access subscription or Editorial Subscription permission is required".

*Where should questions be directed?*
The listing points users to their own Getty Images representative.

*Can rights be checked before committing to a file?*
They can, by the listing's account. Usage rights and restrictions for any image or video appear in the conversation itself, so a user knows what is cleared to use ahead of downloading. The listing titles this feature "Review licensing before you commit".

*Is a visit to the Getty Images website needed to get the file?*
No separate trip to gettyimages.com is necessary. After authenticating with a Getty Images account, the user licenses and downloads in one step, and the fully licensed file arrives straight in the user's workflow.

*Which of the server's tools relate to licensing?*
Five of them do. The tools `license_image` and `license_video` cover the two media types by name, and the group also contains `get_available_download_sizes`, `get_rights_faq_answer`, and `list_my_products`.